A few minutes may pass before a Claude Platform vendor has access to create enrollment links for customers applying to Anthropic for zero data retention (ZDR). When creation fails although the user profile ID is right, two things deserve a look: whether the Platform Zero Data Retention terms were accepted, and whether the organization's Verification Portal setting is **Customer use**. The account team handles failures that persist. The error that prompts these checks is a `404`.